**Q: Checking my understanding: in the Bio-Research plugin, trial lookups go through ClinicalTrials.gov out of the box, and the European register is only a suggested alternative. Correct?**

Yes, that matches the connector table. In the Bio-Research plugin from Anthropic's anthropics/knowledge-work-plugins repository, the Clinical trials category has one included server, ClinicalTrials.gov. The EU Clinical Trials Register appears in the plugin's CONNECTORS.md as another option for the category, not as an included server. Plugin files refer to this category as `~~clinical trials`, a placeholder for whatever clinical trials tool the user connects. CONNECTORS.md says that while `.mcp.json` pre-configures specific MCP servers, any MCP server in a category works, so the placeholder isn't tied to ClinicalTrials.gov.